An eligibility list match shows that a customer ("end customer") of a company on Claude Platform appears on Anthropic's list for zero data retention (ZDR), but it doesn't turn ZDR on. The company still has to mark that end customer as eligible and separate their traffic from other traffic. End customers don't have to do anything. For each one checked, the company records the list version's ID (which starts with `elst_`), the date, and the result, because marking an eligible end customer requires the ID.